"No installed connectors found" does not prove that nothing is connected. That answer can appear while several connectors are live and working, and some clients show the user a card and return no data at all. An empty result should therefore be read as "unknown". This warning concerns `ListConnectors`, which reports on a session's connectors, and it is a claim made by the prospect-intake skill in Claude for Financial Advisors, a plugin from Anthropic.